**10 parts out of 515 items**

Only 10 of the 515 items in one NetSuite account were the plant's own parts, and everything else was coffee and retail. The authors of Claude for Manufacturing, a plugin in Anthropic's claude-plugins-official repository, report having seen that account. They cite it in `erp-scope.md`, a reference of the `onboarding` skill, to show that a plant seldom has an ERP account to itself. Such an account may serve other businesses too, it may have been customised one field at a time, or both may be true.